**Opening an eval dashboard with no server**

No web server and no network are needed to view a dashboard written by hand for a `claude-api` skill eval or hillclimb run: it opens straight from `file://`, and its data never leaves the machine. That result depends on two things. Scripts, fonts and images must not come from a CDN or anywhere else on the network, and a `Content-Security-Policy` meta tag has to declare this policy:

```
default-src 'none'; script-src 'unsafe-inline'; style-src 'unsafe-inline'; img-src data:
```